**Fixing a typo in message two of a long conversation**

Correcting one word in an early message looks harmless, but it changes what precedes every later thinking block in a Claude Fable 5.1 conversation. Dropping a tool from the tool list or rewording the system prompt has the same effect. Once any of those three differs, the replayed thinking blocks that follow no longer pass the Claude API's prefix check. The safe routine is to treat the history as append-only: store each assistant reply as it arrived, keep its thinking blocks, and add new turns only at the end.